**Q: Binder Gauntlet's back-test of known binders and non-binders: which part of the skill is that?**

It corresponds to Part A3 of the `binder-gauntlet` skill, titled "controls through the identical protocol". Section 1 of the back-tests page (binder-gauntlet/backtests.md in Anthropic's anthropics/life-sciences repository) sent 26 public sequences, both known PD-L1 binders and presumed non-binders, through the same structure-prediction screen that scores a design panel. That is A3 carried out at a larger scale than a single design session would afford. The match has one gap. A3 also includes a decoy *target* of PD-L1's fold class, and the back-tests page does not cover that item.